A host in a Zoom Video SDK for Web session can restrict screen sharing so that only the host may share, which means a participant is not always permitted to start. For that reason an app should find out the current sharing rules first and call `startShareScreen` afterwards. The Zoom plugin in Anthropic's knowledge-work-plugins repository names two methods for this check: `getSharePrivilege()` and `isShareLocked()`.

```javascript
// Host only: restrict sharing
await stream.lockShare(true);  // Only host can share

// Before attempting to share
const privilege = stream.getSharePrivilege();
```